Before audio can be transcribed in the Claude Cookbook's April 10, 2024 Python notebook that pairs Deepgram transcription with Claude-generated interview questions, two things have to be ready. One is an account with Deepgram, along with the personal API key that belongs to it. The other is a recording hosted on a server and reachable by URL. The key replaces the placeholder string in the variable `DG_KEY`, and the recording's address is assigned to `AUDIO_FILE_URL`:

```python
DG_KEY = "🔑🔑🔑 Your API Key here! 🔑🔑🔑"
AUDIO_FILE_URL = "https://static.deepgram.com/examples/nasa-spacewalk-interview.wav"
```